A statistician is trying to replicate a published result that was produced with an older Claude model, and that model is no longer offered to the general public. She wonders whether Anthropic's free research credits would unlock it.

Retired models, meaning models that are no longer generally available, have their own route. In special cases Anthropic supports API access to certain ones, and users request it through a dedicated form: https://docs.google.com/forms/d/1O2Om9t4CQoLKHQew7XguQYKrPGS8-sCmK42KNXcwn3k/edit.

This request is separate from the External Researcher Access Program, which gives free API credits for AI safety and alignment research on the standard model suite. Standard API pricing applies to retired-model access, so she should budget for it. Since only certain models and special cases are supported, submitting the form doesn't guarantee access.